**Q: To edit a chat message while a Zoom meeting is still running, I assume the path starts with `/meetings/{meetingId}` like most other calls. Correct?**

No. In the Zoom Meetings API these actions on a running meeting use the `/live_meetings/{meetingId}` prefix. The Meetings reference in the Zoom plugin for Claude (anthropics/knowledge-work-plugins) lists them under the In-Meeting Features tag, each with its operation ID, the call's name in Zoom's OpenAPI document:

```
PATCH  /live_meetings/{meetingId}/chat/messages/{messageId}   updateMeetingChatMessageById
DELETE /live_meetings/{meetingId}/chat/messages/{messageId}   deleteMeetingChatMessageById
PATCH  /live_meetings/{meetingId}/events                      inMeetingControl
```

For your edit, send `PATCH` to the message path. Sending `DELETE` to that same path deletes the live meeting message instead. The third call, `inMeetingControl`, performs in-meeting controls. All three paths are relative to `https://api.zoom.us/v2`, and the scopes for each appear on its Zoom API Hub operation page.